Spellbook, whose Claude-powered agents draft and review contracts, cut the time to complete an agreement 10x, according to Anthropic's Spellbook case study. Work that took roughly 10 hours of lawyer time now takes about one. The case study puts a price on the old way of working: before large language models, a single agreement could absorb those 10 hours, and at a top firm where a partner bills $1,000 an hour, that made it a $10,000 document.